Reviewers at a logistics software firm keep noticing that someone has rewritten a helper function that already exists under another name. A developer builds a pull request bot with Claude to flag such duplicates, but its text search only catches matching identifiers.

The bot needs embeddings, vectors that let it measure similarity in meaning, from a model suited to source code. Anthropic does not offer an embedding model. At Voyage AI by MongoDB, one available provider, the latest-generation choice is `voyage-code-4`, optimized for code retrieval and agentic coding applications. Its previous generation is `voyage-code-3`. Both have a 32,000-token context length and support 256, 512, 1024 (the default), or 2048 dimensions.

In Python, with the `voyageai` package and `VOYAGE_API_KEY` set:

```python
import voyageai

vo = voyageai.Client()
texts = ["def km_to_miles(km): return km * 0.621371"]
result = vo.embed(texts, model="voyage-code-4", input_type="document")
```